**Why some permission rules show a tool name in telemetry**

An entry like `Read([REDACTED])` reveals which tool a managed permission rule targets while hiding the rule's content. Claude Code keeps the tool name only for tools built into that Claude Code version and for `mcp__` references, `mcp__jira__create_issue` being one example; every remaining rule turns into a bare `"[REDACTED]"`. The treatment is the same for `permissions.allow`, `permissions.deny`, and `permissions.ask`. These entries sit in `managed_settings.settings`, exported with `OTEL_LOG_MANAGED_SETTINGS=1` on `claude_code.managed_settings_resolved` OpenTelemetry events from v2.1.274.